**Scope of a customer-managed encryption key for Claude Enterprise MCP tunnels.** If an organization uses customer-managed encryption keys, its own key encrypts two items of tunnel data. One is tunnel names. The other is certificate authority (CA) certificates, which Anthropic uses to verify the server certificate of the organization's proxy. Timing is part of the rule: the key encrypts the names and CA certificates that the organization adds while that key is active.